A server-monitoring assistant runs a shell command for Claude, sends back the output, and removes web fetch from the tool list to slim the follow-up. The request fails with a 400 ending ``but no `web_fetch` tool was provided``.

Claude had called `web_fetch`, a server tool that Anthropic runs, in parallel with the app's own client tool. The Claude API holds the server call until client results arrive, so the resume request must still define it. Keep the same `tools` array.

The follow-up user message has a strict shape too: only `tool_result` blocks, one for each client `tool_use` block in the response.

```json
{
  "role": "user",
  "content": [
    {
      "type": "tool_result",
      "tool_use_id": "toolu_01PjgRJLbXrXEMZwDNYLnBqk",
      "content": "Linux demo-host 6.8.0-52-generic x86_64 GNU/Linux"
    }
  ]
}
```

The `server_tool_use` block gets no `tool_result`, and no text belongs in this message.